An engineer writing an MCP client for a cloud dashboard has a tool whose `region` argument is sometimes left empty. To keep his code uniform, he always sends the matching HTTP header and fills it with the word "null" when there is nothing to send.

SEP-2243 (created 2026-02-04, Final) rules this out for the Model Context Protocol's Streamable HTTP transport. A tool's schema can mark a parameter with `x-mcp-header`; for example, `"x-mcp-header": "Region"` mirrors the argument into a header named `Mcp-Param-Region`. When the marked parameter is null, as in `"region": null`, the client MUST omit the header. When the parameter is not in the arguments at all, the client MUST omit it as well. An empty string is a different case, sent as a header with an empty value. The current MCP specification takes precedence over the SEP's historical text.